From lowest to highest, the latest version numbers of Anthropic's Claude API tools run as follows: `0.5.0` for the beta Rust SDK, `1.25.0` for the TypeScript SDK and the PHP SDK, `2.24.0` for the `ant` CLI, `2.25.0` for the Python SDK and the Ruby SDK, `2.27.0` for the Go SDK, `3.27.0` for the Java SDK, and `13.25.0` for the C# SDK. A program that needs these values can fetch them in JSON form from this address:

```
https://platform.claude.com/docs/sdk-versions.json
```